# Troubleshooting: Claude Fable 5.2 starts too many subagents

**Symptom.** Sessions cost more than expected, and logs show Claude Fable 5.2 launching subagents (helper model sessions started through a tool) beyond what the work requires.

**Check the effort level.** In an agentic coding product, Anthropic saw Claude Fable 5.2 at higher effort levels like `xhigh` and `max` use subagents to review its own output, something Claude Fable 5.1 skipped on identical tasks. Extra review subagents after a migration may come from this.

**Search your prompts.** Delegation varies with harness and task. Claude Fable 5.2 rarely delegated on short tasks with a minimal tool, and did so readily where prompts invited it. Read the system prompt, skills, and agent files for instructions to delegate, and review those first.

**Decide whether the tool description needs work.** Over-delegation is the only reason to change it. Harnesses that invite delegation and spend a large share of tokens on subagents gain the most. If your description is plain and nothing else requests delegation, you can likely leave it.

**Rewrite it if needed.** The new description should cover three things:

- what a subagent adds to the session's cost
- when delegating is worthwhile and when it is not
- how the model should brief a subagent that it starts

Should delegation remain too high, expand on what a subagent costs in your harness and test again. At `high` effort, Anthropic measured about half as many subagents from Claude Fable 5.2 with a longer, cost-focused description as with a shorter one. Roll the new description out in new conversations only, because changing `tools` on a resumed conversation can fail the prefix check and return a 400 error.